**A local command runs instead of the claude.ai skill**

In the Claude Code terminal, a skill synced from a claude.ai account loses a name clash. Suppose a file in `.claude/commands/` or a skill stored at any local level is called `deploy`, and so is a synced skill: typing `/deploy` runs the local one. Built-in commands and bundled skills win the same way. Reaching the synced skill takes its full name, shown in `/skills`, because the other command is what answers to the shared `/<name>`.